`context_management` is the request field that invokes context editing on the Claude Messages API. It goes in a request to the `/v1/messages` endpoint and has the API clear selected content from conversation history before the prompt reaches Claude. The available strategies are tool result clearing (`clear_tool_uses_20250919`) and thinking block clearing (`clear_thinking_20251015`). Because context editing is still a beta feature, the field is not enough by itself. The request must also carry the beta header `context-management-2025-06-27`.